**Q: I'm building my first MCP app with the mcp-server-dev plugin, and one widget only shows a chart. Does it still have to send something back to the chat, the way a picker does?**

No. The widget-templates reference of the `build-mcp-app` skill, part of the mcp-server-dev plugin in anthropics/claude-plugins-official, treats charts and previews as display-only widgets. A widget here is an interactive HTML view rendered inline in chat, and a display-only one never calls `sendMessage`, the method that posts a message into the conversation. In the reference's words, these widgets "render and sit there." The picker template differs: it calls `app.sendMessage` when the user clicks an item. The chart template just receives the tool result in `app.ontoolresult`, draws it and stops.